Claude Fable 5 scored about 30% on the hardest subset of Frontier Code, according to a claude.com article dated July 10, 2026. On that same subset, the prior Opus model scored around 10%. Frontier Code is the benchmark that Cognition, the maker of the AI software engineer Devin, built because other benchmarks rewarded code that passed tests but wouldn't hold up in a real codebase.